Mei has a list of pass criteria for her literature-summary skill and one fresh result from it. She wonders whether her criteria are precise or whether they only make sense inside her own head.

The Claude Academy course AI Fluency for Scientists (beta) tests such a list, called an eval, with two graders. Mei grades the result herself first. Then, in the same chat where the skill ran, she asks Claude:

```
Grade that result against this eval:

[your eval]

Give me pass or fail for each line, with the evidence.
```

She compares the two sets of grades line by line. Wherever she and Claude disagree, that line of the eval is too vague, so she rewrites it.